Writing `mcpservers` with the wrong capitalization in a plugin manifest is enough to block a Claude plugin directory submission, because the plugins reference sets the exact spelling. Nesting a component declaration inside the manifest's `experimental` object blocks it too. The finding has no title, so the validation report spells out the rule in words. This check applies to the component-declaring keys of `.claude-plugin/plugin.json`, for example `hooks` and `mcpServers`.